**A user uploaded a Word file to a chat. I downloaded it through the Compliance API and got plain text under the .docx name. I thought downloads were exact copies?**

They aren't always. The file content endpoint of the Claude Enterprise Compliance API streams whatever claude.ai stored for the file, and that can differ from the upload. Some documents attached to chats, for example Word files, PowerPoint files, and some PDFs, are stored as the text claude.ai extracted from them. For those, you receive the extracted text under the original file name, and the original document isn't available through the Compliance API.

Images can differ too: the endpoint may serve a processed copy instead of the uploaded bytes.